**`version` and `author` in a Claude Code `plugin.json`**

The `version` field in a Claude Code plugin manifest is optional. When it is set, users stay on that version until the plugin's author changes it. The `author` field says who gets credit: inside it `name` is required, while `email` and `url` may be left out.

```json
{
  "name": "my-first-plugin",
  "version": "1.0.0",
  "author": {
    "name": "Your Name"
  }
}
```